The operations lead at a small real estate agency keeps a list of the outside services that each Claude plugin used by the team reaches. An agent has asked to add a plugin for trimming property walkthrough videos, and the lead needs to fill in the line for it.

The plugin in question is Video Editor AI, from the Claude marketplace. Among the items that its listing shows as included is a component named "Video Editor AI Megascenes", and the listing says that this component connects to megascenes.com. The lead can record megascenes.com as the service for this plugin. The connection matches the plugin's stated purpose: it trims and edits a video from the user's MegaScenes library with cuts, transitions and effects, and saves the result as a finished MP4.